**Code review: capability flags in a `models.settings` entry**

This change to the settings file of a self-hosted Claude Managed Agents server adds a model to the catalog:

```yaml
models:
  settings:
    acme-sonnet:
      fast_supported: false
      system_message_supported: true
      forced_tool_choice_supported: false
      effort_supported: true
      thinking: adaptive
```

**`system_message_supported: true` blocks the merge for now.** The flag lets sessions on this model accept `system.message` events. Has someone confirmed that our inference provider takes a message with the `system` role on this model? If it refuses, each later turn of any session that received the event fails, and reverting the flag to `false` doesn't repair those sessions.

**`effort_supported: true` is incomplete.** If the model has no built-in effort levels, `effort_levels` is required, chosen from `low`, `medium`, `high`, `xhigh` and `max`. If it has no built-in default, `effort_default` is required too. That field supplies the level for sessions whose agent names none, and it has to be a member of `effort_levels`. Assuming the model accepts these levels, add:

```yaml
      effort_levels: [low, medium, high]
      effort_default: medium
```

**`forced_tool_choice_supported: false` is fine.** It declares that the model doesn't accept a request forcing one particular tool call, so the server never forces a tool on it. The only time the server sends such a request is to run a `web_search` or `web_fetch` call.

**`thinking: adaptive` is valid.** The server can request `enabled` or `adaptive` thinking. Should this switch to `enabled`, `thinking_budget` is the token budget that the server sends with it.